**Code review: a Python agent loop on the Claude API with a missing branch**

The submitted code uses the Anthropic Python SDK with `claude-sonnet-5`. The `tools` array, the `messages` list and the `run_tool` function are defined earlier in the file.

```python
client = anthropic.Anthropic()

while True:
    response = client.messages.create(
        model="claude-sonnet-5",
        max_tokens=1024,
        tools=tools,
        messages=messages,
    )

    if response.stop_reason == "end_turn":
        for block in response.content:
            if block.type == "text":
                print(block.text)
        break

    elif response.stop_reason == "tool_use":
        tool_results = []
        for block in response.content:
            if block.type == "tool_use":
                result = run_tool(block.name, block.input)
                tool_results.append(
                    {"type": "tool_result", "tool_use_id": block.id, "content": result}
                )
        messages.append({"role": "assistant", "content": response.content})
        messages.append({"role": "user", "content": tool_results})
```

**Approved as written.** The skeleton matches a minimal agent loop: create the client, call `client.messages.create` inside `while True:`, and switch on `stop_reason`. The two appends are also in the right order. Claude's own content is recorded as the `assistant` turn, and the list of `tool_result` blocks comes after it as the `user` turn, both before the next call.

**Blocking issue.** An agent loop needs three branches and this one has two. The value `tool_use` means run the tools and go around again, `end_turn` means Claude has finished, and everything else, for example `max_tokens` or `refusal`, has to end the loop too.

Consider a reply that is cut off at the 1024-token limit. Its stop reason is `max_tokens`, so neither branch matches and `messages` stays as it was. The `while True:` then sends an identical request, and each repeat is paid for.

**Requested change.** Add a final branch that reports the stop reason and exits:

```python
    else:
        print(f"Stopped early: {response.stop_reason}")
        break
```